Tomasz maintains a small Rust program that lets AI tools query his weather station, packaged as a Model Context Protocol (MCP) server on crates.io. His first user wrote back asking how the program starts and whether it has to be fetched again for every session.

For a server listed in the MCP Registry (currently in preview) as a Cargo package, the answer is one installation followed by direct execution. The user runs `cargo install <crate>`, substituting the crate's name. Cargo places the compiled binary on PATH at `~/.cargo/bin`. From that point, an MCP client launches the server by calling the binary by its name.

The install step happens a single time and is not repeated per invocation. Tomasz's user does need the Rust toolchain (`rustup`) on the machine in order to run `cargo install` in the first place.